**Q: Our alerting bot posts into a channel Claude Tag is in. Claude never responds to the alerts. Why, and can I change it?**

Claude Tag doesn't reply to an untagged message that another app or bot posted. It reads the message, but only as context. That differs from a person's untagged channel message, which Claude sometimes answers on its own under the default setting.

To get a reply, configure the app so that it includes `@Claude` in the text of its message. Don't treat that as a certainty, though. In some cases a mention from an app or bot still goes unanswered, so a tagged alert isn't sure to get a response from Claude.